**Two missing files, two different 404 messages from the Compliance API. Do they mean different causes?**

No, the wording follows the kind of ID you sent. A `claude_file_...` ID produces this body on both the file endpoints and the generated-file endpoints, naming the file's underlying UUID in place of your ID:

```text
File not found: 0d3b8f72-6c1e-4a59-b2de-7f4c9a1e5b60
```

A `claude_proj_file_...` ID produces this one:

```text
No file is found with the provided id.
```

Both carry type `not_found_error`, and both can mean the file was deleted or doesn't exist in any organization your key can read. For `claude_proj_file_...`, the ID may also simply predate the file's last save.